# How to fetch one Managed Agents agent from Amazon Bedrock with curl

Get Agent (Amazon Bedrock) is a beta endpoint of the Claude API. It reads back a single Managed Agents agent on Amazon Bedrock, and the steps below build a working call to it from a shell.

**1. Find the agent's identifier.** The route is `GET /anthropic/v1/agents/{agent_id}`. The path parameter `agent_id` is a string that uniquely identifies the agent you want. Store it in a shell variable named `AGENT_ID`.

**2. Set the region.** The example request goes to a regional AWS host, `https://bedrock.$AWS_REGION.amazonaws.com`, so `AWS_REGION` needs a value before the command runs.

**3. Export AWS credentials.** The example authenticates with AWS Signature Version 4 (SigV4), the AWS request-signing scheme, for the `bedrock` service. It uses three values: an access key ID, a secret access key and a session token. The session token travels in the `x-amz-security-token` header.

**4. Add the Anthropic headers.** Both `anthropic-version` (a string) and `anthropic-beta` (an array of `AnthropicBeta` values) are optional on this endpoint. The example sends `2026-10-21` for the first and `managed-agents-2026-04-01` for the second.

**5. Run the command.**

```bash
curl https://bedrock.$AWS_REGION.amazonaws.com/anthropic/v1/agents/$AGENT_ID \
    -H 'anthropic-version: 2026-10-21' \
    -H 'anthropic-beta: managed-agents-2026-04-01' \
    --aws-sigv4 "aws:amz:$AWS_REGION:bedrock" \
    --user "$AWS_ACCESS_KEY_ID:$AWS_SECRET_ACCESS_KEY" \
    -H "x-amz-security-token: $AWS_SESSION_TOKEN"
```

The region appears twice in this command, once in the host name and once in the `--aws-sigv4` string. The `--user` option carries the access key ID and the secret access key, joined by a colon.